**Q: I'm brand new to calling Claude from code and I'll be doing it on Vertex AI. What do the first lessons of the Claude Academy Google Cloud course actually teach?**

The opening module of "Claude on Google Cloud" is named "Accessing Claude with the API". It begins with getting connected, through the lessons "Accessing the API", "Vertex AI Setup" and "Making a request". Next come "Multi-turn conversations", "System prompts", "Temperature" and "Response streaming". The last two lessons are "Controlling model output" and "Structured data". Those nine lessons are followed by the "Quiz on accessing Claude with the API", and then the course continues to its second module, "Prompt evaluation".